When tasks in an Astravue workspace need to be created, updated, or deleted in bulk from Claude, the matching tools are `astravue_bulk_create_tasks`, `astravue_bulk_update_tasks` and `astravue_bulk_delete_tasks`. Tags can be created in bulk with `astravue_bulk_create_tags`. These four bulk tools belong to the Astravue App, a plugin in the Claude marketplace.